**The fork panel in Claude Code**

The fork panel sits below the prompt input in Claude Code and shows one row for the main session plus one row per fork. A fork is a subagent that inherits the conversation so far, and it runs in the background while you keep working. Its result arrives as a message in the main conversation. Claude Code removes the row when a fork finishes successfully. The row of a fork that failed or that you stopped stays for 30 seconds, the same as for any other background subagent.